# How to register and activate External Storage with the Claude API

External Storage, in the Claude API beta reference, is a bucket in an organization's own cloud account that has been registered with the organization. These steps take a bucket from registration to availability.

**1. Register the bucket.** Call Create External Storage:

```
POST /v1/organizations/external_storage
```

The new entry is saved with the status `pending_configuration`. Verification happens later, when the storage is activated.

**2. Find the entry.** `GET /v1/organizations/external_storage` returns the organization's External Storage with the newest first. To look at a single entry, call `GET /v1/organizations/external_storage/{external_storage_id}`.

**3. Activate it.** Call Activate External Storage:

```
POST /v1/organizations/external_storage/{external_storage_id}/activate
```

This request verifies pending storage and makes it available. It does that work only for pending storage. If the storage is already available, active or draining, the call returns it unchanged and runs no check, so repeating the call on such storage does not verify the bucket again.

**4. Rename it if needed.** Update External Storage is a `POST` to `/v1/organizations/external_storage/{external_storage_id}`, the path that Get External Storage uses with `GET`. The update gives the storage a new name or clears its name. Because it works in any status, this step can come before activation or at any point afterward.